Amazon Ads by Markifact is a plugin listed in the Claude marketplace. Its listing describes three things a user can do with it from inside Claude: create Amazon Ads, manage them, and report on them. The plugin carries the name of Markifact, and the listing refers to the component doing the work as Markifact's Amazon Ads MCP. The opening line of the listing reads: "Create, manage and report on Amazon Ads in Claude."